**Does Claude's thinking feature qualify for zero data retention?**

Yes, with one exception to check. Thinking, which lets Claude work through a problem before it answers, is eligible for zero data retention (ZDR) on Claude Platform. However, restrictions apply to Covered Models.

The eligibility therefore isn't unconditional across every model that supports thinking. Before treating a request with thinking as ZDR-eligible, find out whether the model you call is one of the Covered Models, and if it is, review the restrictions that apply to it.